Seedance 2.0 Reference-to-Video (R2V) is a video model that the QuickDesign skill lists under the slug `seedance-2.0-r2v`, with category `video_generate`, provider fal or kie, and status primary. The skill belongs to the quickdesign plugin in the anthropics/claude-plugins-community GitHub repository. It makes R2V the default for every spoken-script video: UGC (user-generated-content style), talking avatar, promo, explainer and multi-scene ad, whether single- or multi-segment. Claude is told to leave it only when the user explicitly opts for another model, for example "use Sora 2" or "use Kling", or when R2V is no longer in the registry.